**`terminal host process died — its output is gone; the command was not run again`**

Claude Code's agent view shows this text on a row that runs a shell command when the host process for that row's terminal dies. Running `claude attach` on it prints `This command's terminal host process died — its output is gone and the command was not run again`. Claude Code never reruns the command on your behalf, and neither `Enter` nor `claude attach` restarts the row. To run it again, dispatch the command anew.